According to the vendor-ai-review skill in Anthropic's ai-governance-legal plugin (repository anthropics/claude-for-legal), reviewing a vendor's AI terms complements a DPA that is already in place and is not a substitute for it. The two documents cover different ground: the DPA governs data protection obligations, while the AI terms govern model-specific rights and risks. The skill concludes that both need to be reviewed.